**Decision guide: choosing a skill for editorial work in the Agility CMS plugin for Claude**

The Agility CMS plugin for Claude divides its work among named skills. Four questions help match an editorial request to one of them.

**Has the plugin just been connected?** If so, the get-started skill applies. The same holds when the user asks to set up or get started, or is new to Agility CMS in the chat. This skill confirms the connected account and assists with picking an instance.

**Is the request about how the words sound?** Copy that has to match an organization's brand voice and guidelines is the job of brand-voice, which can either write it or review it. Its range covers website copy, articles, headlines, calls to action, meta descriptions, emails and social posts.

**Does the request concern an entry in the CMS?** Drafting new content or changing existing content calls for edit-content. Blog posts, articles, products, authors and any list content count as content items, and the skill can find, create, update or translate them.

**Is a page or the site's arrangement involved?** The build-pages skill explores and changes the page structure of an Agility CMS site. Viewing the sitemap or page tree, reading a page, creating a folder or page, and adding components (modules) to a page all belong there.

Articles show up under two skills. Matching an article to brand guidelines is brand-voice work, while creating, updating or translating the article as a content item is edit-content work.